"Which Anthropic package do we actually need?" asks the new technical lead at a veterinary clinic software company. Her backlog mixes an appointment-notes feature, some terminal chores and environment setup, and she suspects one download will not cover them all.

Anthropic's official tooling for the Claude API comes in four kinds, and she can sort the backlog by them:

- Application code that calls Claude uses a client SDK, a general-purpose Messages API client available in eight languages (Rust is in beta).
- Terminal chores use `ant`, the CLI for shell scripting and interactive use.
- Environment setup uses the `anthropics/anthropic` Terraform provider, which manages Claude Platform resources such as workspaces and agents as code.
- Code already written for another framework uses a library or integration, which exposes Claude inside that framework's API surface rather than the Messages API directly.